**Q: New S3 bucket is created and connected for Enterprise Frontier Safeguards. What do I click in the Claude Console to switch over?**

The switch happens per workspace, so repeat it in every workspace that uses the old bucket:

1. Under **Sealed Safety Data storage**, select the new bucket.
2. Check **Safety Case and Transcript storage**. If that setting also uses the old bucket, select the new bucket there too.
3. Save.

A workspace on Enterprise Frontier Safeguards (EFS, in beta) with customer-owned storage has these two storage settings, and both can name the same bucket. That's why the second one needs a look before you save. On Claude Platform on AWS, ask your Anthropic account team before you change the bucket.